The nda-review skill in Anthropic's commercial-legal plugin gives Claude a ladder of redline edits, from smallest to largest. Replace a word before a phrase, as in "twelve (12)" becoming "twenty-four (24)". Replace a phrase before a sentence, as in "paid by the Buyer" becoming "paid and payable by the Buyer". Restructure a subclause before replacing the sentence, for example by adding "(a)" and "(b)" to split a compound condition. Finally, replace a sentence before replacing the clause.